An events company invites freelance photographers into a planning channel as Slack guests. Claude used to stay quiet there, and after the channel moved under Terraform it began answering with the freelancers present.

The likely cause is a missing `guest_policy`. In the Anthropic Terraform provider's Claude Tag channel and workspace resources (beta, Claude Enterprise organizations only), it is one of five settings that an apply clears when omitted. Clearing a stored value of `restrict` can let Claude answer while a Slack guest is in the channel, since the channel then inherits the setting.

The fix is to declare the `restrict` policy in the resource's `settings`. Because `guest_policy` is an object in the API and takes a different form in Terraform, the Terraform Registry entry for `anthropics/anthropic` is the place to check the syntax.